A product manager at a developer-tools startup is choosing a model for an assistant that must follow hours of a programmer's work. Her worry is that the assistant will lose track of what happened earlier and suggest something that ignores it.

Windsurf faced the same selection question for Cascade, its AI coding agent. According to Anthropic's case study, Windsurf chose Claude specifically for its ability to understand and reason about long sequences of development activity. The mechanism is Claude's extensive context window, the amount of material the model can take into account at once. That window allows Cascade to stay aware of everything that has happened in a development session. Cascade then uses this history to make better decisions about what to do next. The case study describes Claude in general and does not name a particular model version.